**Who said what about Claude Design**

Anthropic's article "Claude Design now stays on brand for daily work" carried statements from Anthropic, from one user, and from partner companies whose apps connect to Claude Design.

**Anthropic** stated its goal as "letting you explore more directions than a deadline usually allows and making the handoff to polish or build as easy as possible." It also reported that over one million people used Claude Design in its first week.

**Alex Lieberman**, cofounder of Morning Brew and Tenex, called Claude Design "the first place I go" for design directions for Tenex's site, new brand assets, or presentations. He described the handoff to Claude Code as making the move from prototype to production seamless.

Several partners spoke about taking a design further. **Gamma** wrote that "anything you design in Claude can move straight into Gamma, fully editable." **Canva** described users turning an initial Claude Design prompt into usable work inside its AI and design platform. **Miro** said the connection lets a concept reach its shared canvas early, ready for a whole team to refine.

Other partners spoke about building and shipping. **Replit** said that through the Claude Design MCP integration, "builders can now design on-brand apps in Claude Design and build, refine, and ship them in Replit." **Lovable** said users can bring ideas to life in Lovable "as production-ready applications." **Vercel** said designers and developers can take a concept to a polished interface, "then push it straight to Vercel to ship." **Wix** pointed to the connection with Wix Headless, which it said gives designers a path to Wix's backend infrastructure without leaving their creative process.